**Where does my privilege answer get saved in /chronology?**

It goes in the header of the chronology itself. The claude-for-legal `/chronology` skill asks before extraction how the sources were privilege-screened, and it tells Claude to record the choice in this form, with one of the three values:

```
privilege_posture: A-cleared | B-mixed | C-aborted
```

`A-cleared` means you had already screened all sources, `B-mixed` means they were mixed or not yet screened, and `C-aborted` means the run was paused for screening. For B or C, the skill also has Claude record a brief rationale.